A notebook that users can run immediately as a self-contained example, that tackles a practical real-world use case, that teaches through a problem with clear educational value, and that shows Claude API/SDK capabilities directly is the kind of new cookbook Anthropic's repository seeks. Those four qualities are listed in the Claude Cookbooks Issue & Contribution Guidelines, which invite proposals for cookbooks demonstrating what Claude can do.